**Raw versus calculated data in instrument-data-to-allotrope**

The `instrument-data-to-allotrope` skill, part of Anthropic's bio-research plugin, marks one rule as important for Allotrope Simple Model (ASM) output: raw measurements must be separated from calculated or derived values. Raw data, meaning direct instrument readings, goes in `measurement-document`. Calculated data, meaning values derived from other data, goes in `calculated-data-aggregate-document`.